**Viewing untrusted Claude eval cases safely in a browser**

Showing a Claude app's eval inputs as HTML requires that their untrusted text be escaped, sanitized and sandboxed. Within the `/claude-api build-eval` workflow, a single tool does this, and anyone not using it should stay with a markdown file. The tool takes cases that already match the row shape of eval results and writes `report.html` for the reviewer to open. It is called the report builder.